Before each release of her bank's mobile app, a QA tester has limited time and a long list of screens. The app embeds Zoom Contact Center for customer support, and she needs to decide which parts of that integration to check every single time.

The partner-built Zoom plugin in Anthropic's knowledge-work-plugins repository names them in its Contact Center versioning reference. Four critical flows should be validated on every release:

- launch/init
- engagement events
- channel open/close
- rejoin (mobile)

Rejoin is marked as a mobile flow, so it belongs on her checklist because her app runs on phones. Validating these flows is one step of the reference's practical version policy, alongside tracking the SDK version in runtime telemetry and maintaining a scheduled upgrade cadence.